**Skill file digests in SEP-2640**

A digest, in SEP-2640 (the Model Context Protocol Skills Extension proposal, created 2026-04-23, status Final), is the SHA-256 hash of a file's raw bytes. It is written as a fixed prefix followed by the hash:

```
sha256:{hex}
```

The `{hex}` part is 64 lowercase hexadecimal characters. A skill served over MCP is described by an entry whose `resources` array lists the skill's files as `{uri, digest, size}` triples, and each triple carries the digest of the file found at its `uri`.